**Memory version retention**

A memory version, the immutable snapshot written whenever a memory changes in a Claude Managed Agents memory store (beta), is kept for 30 days after it is written. One exception applies: the recent versions of a live memory, meaning one that has not been deleted, are always kept regardless of age. As a result, a memory that changes infrequently might retain history reaching back more than 30 days.